**Moving accumulation code from a blocking stream to an async one**

Porting streaming code from the synchronous to the asynchronous side of the Anthropic Java SDK changes the spot where events get recorded. In the blocking version, events flow through `streamResponse.stream()`, and the recording step is a stage in that pipeline:

```java
.peek(messageAccumulator::accumulate)
```

In the async version, events reach a callback, so the recording step moves into it:

```java
.subscribe(event -> messageAccumulator.accumulate(event))
```

The recorder in both cases is a `MessageAccumulator`, made with `MessageAccumulator.create()`, which builds a `Message` out of the events of a streamed Claude response.